**Q: My browser shows sessionKey, sessionKeyV2 and activitySessionId for claude.ai. What are they, and how long do they live?**

All three are authentication cookies set by Anthropic itself, which makes them first-party cookies. They apply to anthropic.com, claude.ai and console.anthropic.com. Their lifespans differ considerably:

- `sessionKey` lasts 1 month.
- `sessionKeyV2` lasts 1 hour.
- `activitySessionId` lasts 12 hours.

Note that `sessionKeyV2` is the shortest-lived of the three and `sessionKey` the longest. Anthropic classes all of them as necessary cookies, its category for cookies that provide the basic functionality of its Services, so they cannot be refused.